**My skill has dozens of supporting files. Served over MCP, does that mean dozens of requests every session?**

Only if the session uses all of them. SEP-2640, the Model Context Protocol (MCP) Skills Extension created on 2026-04-23, has no archive form, so each file takes its own round trip. Hosts retrieve files only as they are needed, though, so the cost scales with the files a session actually uses and not with the size of the skill. A session that needs `SKILL.md` and two supporting files does not pay round trips for the rest.

One other limit comes from having no archives: executable bits and symlinks have no representation when files are served as individual resources. Do not design an MCP-served skill that depends on either.